**Briefing: Anthropic's webinar on Claude Cowork in marketing**

"How Anthropic's marketing team uses Claude Cowork" is a webinar from Anthropic that is available on demand. It has two featured speakers. Austin Lau works in Growth Marketing at Anthropic, and Emily Holman works in Product Marketing at Anthropic.

Lau's part of the session has two stages. He first shares how he decides what belongs in Claude Cowork and what belongs in chat. He then demos three of the workflows that he runs in Cowork every week: a morning briefing, a Google Ads search term audit, and a live reporting dashboard.

The morning briefing is the workflow that Anthropic describes as scheduled. Overnight, it pulls from Slack, Gmail, and the user's ad platforms. According to Anthropic's description of the webinar, the purpose is that "the day's priorities are waiting when you sit down," which means the collection happens before the marketer starts work.

Beyond the demos, Anthropic says the session gives practical answers on three topics. Two of them are connectors and scheduling. The third is how viewers can get workflows like Lau's running on their own accounts. Scheduling is therefore present twice in the webinar, once as a feature of the overnight briefing that Lau demonstrates and once as a subject of the practical guidance for viewers.